**Outbound and inbound IP addresses at Anthropic**

Anthropic's outbound IP addresses are the ones its services connect from when they reach your systems, such as an MCP server. Its inbound IP addresses are the ones your network connects to when it reaches the Claude API, Claude Console, or claude.ai, including Team and Enterprise plans. Both labels describe direction from Anthropic's point of view. The addresses in each group are fixed and don't change without notice, although some traffic uses other addresses.